# Troubleshooting: A Stateful MCP Server Behind a Round-Robin Load Balancer

This entry follows the analysis in SEP-2575, "Make MCP Stateless", a Model Context Protocol (MCP) proposal created on 2025-06-18. It applies to the stateful design of that time, in which an initialization handshake established a session between client and server. SEP-2575 is a Final, historical record, so check the current MCP specification and its changelog for present requirements.

**Symptom.** Several instances of an MCP server run behind a simple stateless load balancer, such as L4/L7 round-robin. A client initializes, and its later requests arrive at backends that do not have the correct session state.

**Cause.** In stateful MCP, a server has to retain session state from earlier requests to understand later ones, and a client's session is coupled to the one instance that holds that state. A stateless balancer spreads the client's requests over different backends. SEP-2575 called load balancing the most critical issue with stateful MCP, and it described the dependence on retained state as directly opposed to modern cloud-native design, which favors stateless services for resilience and scalability.

**Workaround and its cost.** Operators were pushed toward solutions such as sticky sessions, which bind a client to a specific server. The proposal judged these complex and fragile. They complicate the infrastructure, they can distribute load unevenly, and they make horizontal scaling non-trivial.

**Underlying remedy.** The goal that SEP-2575 set was a truly stateless protocol, meaning that each request is self-contained and understandable in isolation. Its authors valued that property for its inherent simplicity, scalability and reliability.